**Which name each Claude Code plugin command uses**

Installing a Claude Code marketplace plugin, reading the output of `claude plugin list` and finding the plugin's key under `enabledPlugins` in the settings file all involve the install id, `<entry-name>@<marketplace>`. Its first part comes from `marketplace.json` and is called the entry name. Running a skill such as `/my-first-plugin:hello`, or calling `claude plugin details`, relies on the `name` in `plugin.json`, known as the manifest name.

```bash
claude plugin install my-first-plugin@my-marketplace   # entry name
claude plugin details my-first-plugin                  # manifest name
```